Twelve forbidden words sit in the config file of a ski resort's lift-report agent, and any terminal command from Claude that avoids them is executed. That design is a blocklist, and it misses every command its author didn't anticipate. For the Claude API's bash tool (`bash_20250124`), where the application runs the commands and owns the safety checks, an allowlist is preferred: name what may run and refuse the rest.

```python
ALLOWED_COMMANDS = {"ls", "cat", "echo", "pwd", "grep", "find", "wc", "head", "tail"}
```

Python code would compare each command's first word with a set like this one. Such a check is still just a tripwire that catches obvious mistakes, and it is not an enforcement boundary. Real control comes from isolation, so the resort should run the entire bash session inside a container or a virtual machine.